**Give me the exact condition for my `should_run()` helper. When is it OK to execute a custom tool call from Claude Managed Agents?**

Return true in two cases only, both read from the call's `evaluated_permission` field, which holds the outcome of the permission check:

1. The value is `allow`.
2. The value is `ask`, and your application has approved that call.

A `deny` call never qualifies, and neither does an `ask` call that is still waiting or that you rejected. Then add one more guard over both passing cases: if the call closed before you ran it, such as after an interrupt, skip it anyway. This logic belongs in your code because your application, not the server, executes custom tools. Permission policies are in beta and need the `managed-agents-2026-04-01` beta header.